The result of a Claude age check is retained, along with details about that check, which can include the verification method the person used. The user's ID and image are handled differently: the company behind Claude doesn't store them. That company, Anthropic, has the check carried out by a third-party provider, Yoti or Persona, to confirm that users are 18 or over.